**Comparison: skill entries and predefined agent entries in `anthropic_beta_agent`**

In the Anthropic Terraform provider, the `anthropic_beta_agent` data source describes a Claude Managed Agents agent. Two of its lists pair an identifier with a version: the agent's skills and the predefined agents for its workflows. They look alike but differ in the identifier's name and in the version's type.

| Path | Identifier | `version` type |
|---|---|---|
| `skills.anthropic` | `skill_id` (String) | String |
| `skills.custom` | `skill_id` (String) | String |
| `multiagent.multiagent_20261001.workflows.enabled.predefined_agents` | `id` (String) | Number |

**Structure.** The `skills` list divides into two nested variants, `anthropic` and `custom`, and the attributes sit inside a variant. An entry of `predefined_agents` has no such split and holds its `id` and `version` directly.

**Identifier.** A skill of either variant is identified by `skill_id`, while a predefined agent is identified by `id`. Both values are Strings.

**Version.** Here the types part ways. Under `skills.anthropic` and `skills.custom` the `version` is a String. Under `predefined_agents` it is a Number.

**Purpose of the agent list.** Predefined agents are saved agents, and the ones listed under `workflows.enabled` are those that a workflow run's plan can use. Each is resolved to a specific version.

**Common ground.** All three rows have exactly two attributes, and all of those attributes are read-only. The provider is in public beta, so breaking changes may require updates to configurations that use it.